A veterinary clinic's appointment-reminder writer was supposed to have moved off its old API key. The TypeScript code gained a `credentials` object, everything kept working, and the key stayed in the constructor. Upgrading `@anthropic-ai/sdk` from v0 to v1 suddenly produces a `TypeError` on that line.

The error reveals that the switch never happened. In v0, a client given both options sent the API key to the Claude API and ignored `credentials`. Version 1, which uses API version `2026-10-21`, refuses the combination because a client holds one credential.

```typescript
// v0: used the API key, ignored `credentials`; v1: throws a TypeError
const client = new Anthropic({ apiKey, credentials });
```

To authenticate with the credentials object, drop the key:

```typescript
const client = new Anthropic({ credentials });
```

A credential passed this way is the only one used, so the client does not look for another in the environment or on disk.